Claire runs engineering operations at a fintech startup where developers use Claude Code with pay-as-you-go API keys, under an arrangement in which Anthropic doesn't store their prompts and responses. She tracks each person's spending by hand and wants proper admin tools without giving up that arrangement.

Her arrangement is Zero Data Retention (ZDR), and she can keep it. Organizations using ZDR for Claude Code through pay-as-you-go API keys can transition to Claude for Enterprise, gaining administrative features while maintaining ZDR for Claude Code. Those capabilities are cost controls per user, the analytics dashboard, server-managed settings and audit logs. For ZDR organizations the dashboard shows usage metrics only, without contribution metrics. To make the move, Claire contacts her Anthropic account team, which coordinates the migration with her.